Most removals at a podcast-advertising copy platform finish cleanly, but one media buyer's record refuses to go. The Claude API answers `400` each time. This buyer is the one who was given a separate environment for their campaigns.

The record is a user profile and the environment is a Claude Platform workspace. When a user profile is attached to a workspace, `DELETE /v1/user_profiles/{id}` is refused with a `400` until that workspace is archived. If several workspaces have the profile attached, every one must be archived before the delete.

Archiving has lasting effects that the team should weigh first. It can't be undone. It stops all requests through that workspace, and the workspace's files and batch results are out of reach afterward. The team should pull out any campaign files it still needs, delete what it must erase, archive, and then send the delete.